`ANTHROPIC_ENVIRONMENT_KEY` stays outside the containers when an orchestrator runs one container per Claude Managed Agents self-hosted session. The key gives access to every session in the environment, so it must not be passed in. The worker inside needs only the per-session work secret, `ANTHROPIC_WORK_SECRET`, provided it is recent enough: `ant` CLI 1.32.0, Python SDK 1.5.0, TypeScript SDK 0.125.0 or Go SDK 1.72.0, or any later version of these.